Which label should an interface show for a resource link in the Model Context Protocol (MCP), schema version 2026-07-28? The one written for people, understandable even without domain-specific terminology, is the optional `title` field of `ResourceLink`. Without it, the display falls back to `name`, whose main purpose is programmatic or logical. For a `Tool` the fallback differs: a present `annotations.title` should be used ahead of `name`.